**Does a notebook where I click through cells count as having an eval?** I'm new to this. It calls my Claude-powered recipe assistant with whatever prompts I type that day.

Not for `/claude-api hillclimb`, the flow that improves a Claude app by iterating against an eval. There, a runnable eval is a script launched from the command line that exercises the app's flow against a fixed set of prompts and prints a score. Your notebook misses on the command line and on the fixed prompts. The flow also asks for two details: the command that runs the script, and where it writes its per-case results. If you have nothing of that kind, run `/claude-api build-eval` and return with a script and a baseline number.